A database administrator keeps six related alarms in one Grafana folder. He wants to handle them as a set, and he also wants a text copy of the team's alarm definitions to commit to version control. Two provisioning endpoints in the grafana-api skill's reference (grafana plugin, `anthropics/claude-tag-plugins`) cover this.

A rule group is a set of alert rules that share one interval. The whole group is read or written in one call, addressed by folder UID and group name:

```
GET /api/v1/provisioning/folder/{folderUid}/rule-groups/{group}
PUT /api/v1/provisioning/folder/{folderUid}/rule-groups/{group}
```

For the text copy, the export endpoint produces YAML or HCL. The parameter `format=yaml` selects YAML:

```
GET /api/v1/provisioning/alert-rules/export?format=yaml
```

Both endpoints deal with rule definitions, not with which alerts are currently firing.